Is there already a traditional ML system routing the tickets? That question decides what inputs and outputs the Claude wrapper function should have. If so, Anthropic's ticket routing guide says to follow the existing automation's signature. If not, its example offers a shape to start from: ticket text goes in, and a one-sentence summary plus an intent label come out. In Python that shape is `classify_support_request(ticket_contents)`:

```python
summary, intent = classify_support_request(ticket_contents)
```